The Usage and Cost Analytics API is a Claude Platform API that reports token usage and cost. It launched in beta on October 29, 2026, and requests to it carry the `analytics-usage-cost-2026-08-24` beta header. It has two endpoints, and they serve both Claude Console organizations and Claude Enterprise organizations:

```
/v1/organizations/analytics/usage
/v1/organizations/analytics/cost
```